A podcast-transcription startup adds a nightly job that reads its Claude throughput ceilings. The developer reuses the workspace key that the production app already has, and the job fails to fetch anything.

The job calls the Rate Limits API, whose endpoints are part of the Claude Admin API and need Admin API credentials. Keys scoped to a single workspace don't work there, and workspace keys fall into that category.

Three kinds of credential are accepted:

- A Console Admin API key.
- An access token with the `org:admin` scope.
- A personal key or service account key scoped to the organization.

With the third kind, the key carries the permissions of the user or service account that it belongs to. The developer swaps the workspace key for one of these three credentials in the nightly job.